Request signing with AWS credentials can be skipped when calling Claude in Amazon Bedrock (`bedrock-mantle`), though AWS prefers signing with temporary credentials wherever it can be done. The unsigned route is therefore the least preferred authentication path, intended for software that is unable to sign. The credential it relies on is a bearer token, which AWS calls an Amazon Bedrock API key.